When Anthropic sends an organization a Safety Case, three jobs have to fit inside 7 calendar days: someone must see the case, look into it, and send back a response. An organization can hand the mechanical parts to its own tooling. Over HTTP, those tools can list cases to spot new ones, pull up the flagged messages for investigation, and deliver the response the team writes. The interface for this is the Safety Cases API, a beta feature that ships within the Compliance API.